Eight "get" tools appear in one Claude marketplace listing. Five have names starting with `get_partner`: `get_partner_context`, `get_partner_opportunity_context`, `get_partner_overlaps_shared_context`, `get_partner_suggestions` and `get_partner_wishlist`. The remaining three are `get_account_context`, `get_ecosystem_activity` and `get_list_context`. All eight belong to Crossbeam's plugin for Claude, which connects a Claude workspace to Crossbeam.